**Q: Is there a plugin that lets Claude remember things from one session to the next using Notion?**

Yes. Notion Memory is a plugin listed in the Claude marketplace, and its listing describes it as "Long-term memory for Claude across sessions via Notion." Notion is the medium through which that memory works, and the memory is meant to carry over from one session to later ones. The plugin includes a skill of its own named notion-memory, and it bundles four further Notion skills for knowledge capture, meeting preparation, research documentation and turning specs into tasks. The marketplace page for Notion Memory is at claude.com/marketplace/plugins/notion-memory and has an "Add to Claude" link.